A design engineer is asked to support a quote and first wants an inventory, for each part, of everything the customer sent that describes its shape. For one part she suspects nothing was sent at all.

On the intake form of the claude-for-manufacturing plugin, that inventory is `geometry_inputs`, a list on each line item of every file or statement the part's shape could be read from. Each entry has a `name`, a `type`, a `revision` (string or null) and a `source_ref` showing where it came from. The seven types are `drawing_pdf`, `drawing_image`, `drawing_text`, `step`, `other_3d`, `text_spec` and `prior_part_ref`.

The field is required but may be empty. An empty list says explicitly that the package carries no geometry at all, which answers the engineer's question about the doubtful part.